**We have lots of Claude Tag bundles, but the API gives me only 20. Where are the rest?**

They're on later pages. Lists in the Claude Tag API, which is in beta for Claude Enterprise organizations, return 20 items by default. Take the `next_page` value from the response and send it as the `page` parameter to get the next page. With that value saved as `NEXT_PAGE`, the request for more bundles looks like this:

```bash
curl "https://api.anthropic.com/v1/organizations/claude_tag/bundles?page=$NEXT_PAGE" \
  -H "x-api-key: $ANTHROPIC_API_KEY" \
  -H "anthropic-version: 2026-10-21" \
  -H "anthropic-beta: experimental-claude-tag-2026-10-21"
```

The lists of a bundle's credentials, domain entries and targets page the same way.